**Q: We push Claude Desktop on 3P settings from the Enterprise Admin Console and never configured an egress list. Now shell commands in Code have no network access and the sandbox toggles are locked. Why?**

That's what an unset `allowedEgressHosts` does when Claude Desktop on third-party (3P) gets its configuration from the Enterprise Admin Console, a bootstrap server, or a managed source such as an MDM profile. The unset key turns on Claude Code's sandbox. Where the sandbox runs, shell commands in it reach no host, and the **Local sandbox** and **Strict sandbox mode** toggles under **Settings > Code** are on and locked.

To let shell commands reach a host, add it to `allowedEgressHosts` in your configuration. None of this limits shell commands where the sandbox doesn't run, such as on Windows.